**Q: I come from software, not biology. What exactly is this PD-L1 thing that the Binder Gauntlet sample has me designing binders for?**

PD-L1 stands for programmed death ligand 1, and its gene is *CD274*. It is an immune-checkpoint ligand, the one that several approved antibody drugs block. Its receptor is called PD-1. The part that matters for design is the N-terminal IgV domain, because that domain carries the face that PD-1 engages. Binder Gauntlet, the guide in Anthropic's life-sciences GitHub repository for designing and checking de novo miniprotein binders, therefore uses the IgV domain of human PD-L1 as its public sample target.